**How a web search appears in a streamed Claude response**

The Claude Messages API can stream a response as server-sent events, and the message arrives as a series of content blocks, each with a numeric index. When the request includes the web search tool, defined as `{"type": "web_search_20250305", "name": "web_search", "max_uses": 5}` in `tools`, the search occupies two of those blocks.

Consider a stream from `claude-opus-5-6` answering "What is the weather like in New York City today?" Index 0 is a short `text` block in which Claude Opus 5.6 says it will check the weather. Index 1 is the search call, index 2 holds the results, and index 3 begins the written answer. Blocks continue until index 17.

The call at index 1 starts with this event:

```sse
event: content_block_start
data: {"type":"content_block_start","index":1,"content_block":{"type":"server_tool_use","id":"srvtoolu_014hJH82Qum7Td6UV8gDXThB","name":"web_search","input":{}}}
```

The block type is `server_tool_use`, its name is `web_search`, and `input` is still an empty object. The results block at index 2 has type `web_search_tool_result`, and its `tool_use_id` repeats the ID `srvtoolu_014hJH82Qum7Td6UV8gDXThB`, which ties the results to the call. Its `content` array lists `web_search_result` items. Each item carries a `title`, a `url`, an `encrypted_content` string and a `page_age`, which may be null.

In this example, one stream carries everything: the call, the results and the answer. It closes with a `message_delta` event whose `stop_reason` is `end_turn`, and then a `message_stop` event.